Halfway through setting up the law-student plugin from Anthropic's claude-for-legal repository, an LLM student called Wen expected to type in her university's name. Claude asked instead what type of school she attends, and she wondered what the difference was.

In Part 1 of `/law-student:cold-start-interview`, the plugin's setup skill, school type is one of four values: T1, T2, T3 or T4. The skill asks for it in order to calibrate difficulty later on, in the drill skills that question the student and in the exam-forecast skill. It states that "the school *name* isn't needed."

Wen therefore answers with the type alone and moves on to the rest of Part 1, which covers her year, her classes this semester, and her bar jurisdiction and date if she knows them.